**List organizations: parameters, order, and fields**

`GET /v1/compliance/organizations` returns each organization covered by the Compliance Access Key used on the Claude Compliance API, whether it is a claude.ai organization or a Claude Console one. Its query parameters are `limit` and `page`. Records arrive in `data`, sorted by `created_at` ascending, with four fields apiece:

```json
{
  "uuid": "5a1b2c3d-4e5f-6789-abcd-ef0123456789",
  "name": "Acme API",
  "created_at": "2025-07-15T14:30:00Z",
  "organization_type": "claude_platform"
}
```